Several clients at Marcus's firm share the surname Miller. When he asks for review prep by name, he wants to be sure that the right family's data is used.

The disambiguation rule in the pre-meeting skill of Anthropic's Claude for Financial Advisors plugin addresses this. It tells Claude to query the CRM (for example Salesforce, Redtail or Wealthbox) by name and confirm identity before pulling anything, and never to proceed on a name match alone. Common names return coincidental matches, and the skill calls pulling the wrong client's data into a prep doc a privacy incident.

When multiple contacts match, the advisor sees the candidates as name, masked email and account, and is asked which household is theirs. A clearly better match (exact email match, most recent activity) is pre-selected as the default, but Marcus still has to confirm it.